After every deploy, a smoke test for a parking-permit portal sends one throwaway prompt to Claude. The Ruby app has OpenTelemetry tracing set up, and the team doesn't want these test calls mixed in with the traces of real applications.

The Anthropic Ruby SDK can switch tracing off for one client. The `open_telemetry:` option of `Anthropic::Client.new` accepts two kinds of value: a hash of settings, or `false`. Passing `false` creates a client with OpenTelemetry tracing turned off.

```ruby
client = Anthropic::Client.new(open_telemetry: {tracer_provider: OpenTelemetry.tracer_provider})
quiet_client = Anthropic::Client.new(open_telemetry: false)
```

The portal keeps using `client`, configured with a hash, for permit questions. The smoke test calls `quiet_client.messages.create` instead. Because the option is an argument to each constructor, both clients can exist in the same program with different tracing behavior.